To have directory groups decide members' roles in a Claude for Government organization, begin with the Owners: pick a group that contains every Owner and nobody else, and map it to the Owner role. Groups can be mapped to seat tiers as well, and Users then shows provisioned members with the tier and role that they received. The page for this work is Group mappings, which the organization's admin view adds under People after SCIM provisioning, also called directory sync, is connected.